Five departments at a shipping-container lessor have each built their own Claude API agent, with five different logging habits. The central platform engineer wants all that activity visible in one place that also offers governance.

Snowflake is a partner destination for Claude's OpenTelemetry traces, and it is described as an agentic control plane with observability and governance built in. Traces are full records of requests, broken into spans such as model requests and tool uses.

API tracing suits this setup because it covers any client, including the OpenAI SDK. An Admin adds a destination in the Claude Console or with the Admin API. It works on the Claude API, Claude Platform on AWS and Claude Models on Google Cloud (Anthropic managed). Client tools run by the SDK's tool runner show up only if a department also sets up SDK tracing.